Claude Tag can watch a support team's escalations channel on the team's behalf. Each time an escalation message arrives, Claude assesses it and routes it, and it @-mentions a person only when the escalation is a P1, the urgent severity level. This behavior depends on setup: the team's ticketing tool is connected, triage is assigned to Claude Tag as a standing responsibility, and proactive replies are on for the channel. The result is that support staff spend less time monitoring the channel for the one urgent escalation.